**Looking at the roles that Anthropic's Terraform provider returns, some are marked built-in and some custom. What's the practical difference? Can our admins edit both kinds?**

Administrators can edit only the custom ones. According to the documentation for the `anthropic_beta_rbac_roles` data source in the Anthropic Terraform provider, a `built_in` RBAC Role is provisioned by Anthropic, and the organization's administrators cannot change or delete it. A `custom` RBAC Role is one that the organization's administrators can both change and delete.

You can tell which kind a role is from the `source` attribute on its entry in the data source's `items` list, where `built_in` and `custom` appear as nested, read-only attributes.